The 10x Genomics Cloud extension, which enables Claude to interact with the platform of the same name, supports five tasks named in its Claude plugin marketplace listing. Users can execute Cell Ranger analysis, upload data, track pipeline progress, retrieve results and perform quality control checks. The pipelines in question are single-cell analysis pipelines, which users handle through conversation with Claude.